**Full input-token cost on every turn: a gateway caching failure**

When each turn in third-party (3P) Claude Desktop is slow and billed at full input-token cost, the provider may be reprocessing the entire conversation every time. Two LLM gateway behaviors cause this. One is altering the tool list or the system prompt between consecutive requests. The other is removing the prompt caching breakpoints that sessions attach to each turn. Those breakpoints are the `cache_control` fields, which the gateway has to pass along as they are or translate for its upstream provider.